# Questions to answer before leaving customer-owned storage in EFS

These questions apply to Enterprise Frontier Safeguards (EFS), which is in beta on Claude Platform, when workspaces send Sealed Safety Data to a bucket that your organization owns.

**In what order does the work happen?**
For an Amazon S3 bucket managed through the Admin API, detach the bucket from each workspace, then hold on to it while it drains, then delete its External Storage (Anthropic's record of the bucket). Anthropic's access is removed only after those three steps.

**Does the workspace stay on EFS after the detach?**
No. Once `inference_data_privacy.safeguards_storage` is set to type `internal`, the workspace comes off EFS.

**Where does new Sealed Safety Data go?**
It goes to Anthropic-managed storage after the change takes effect, unless the workspace returns to Legacy Zero Data Retention (ZDR). A detach, like an attach, takes effect after a delay and not at the moment of the request.

**Can our organization's policy block the detach?**
Yes. Consider a request that sets `safeguards_storage` to `internal` and `human_review` to `enabled`, the latter turning Anthropic Human Review back on. For a workspace that keeps Sealed Safety Data, Anthropic answers with `workspace_policy_violation` in two cases: the policy requires customer-owned storage, or it requires Anthropic Human Review to be off. Update the policy, and send the request afterward.

**We use Google Cloud Storage and want a different bucket. What comes first?**
Talk to your Anthropic account team before moving to a new bucket. The reason is that Anthropic limits the number of buckets.